Hourly or per-minute cost figures aren't available from the Claude API's legacy cost report, `GET /v1/organizations/cost_report`. Costs arrive grouped by day and at no other granularity. A parameter for time granularity does exist, the optional `bucket_width` in the query string, but `"1d"` is its single allowed value. Since `"1d"` is what applies by default, a request can leave `bucket_width` out and still receive one bucket per day.